**Q: Can I point Claude Code's policy helper at `../tools/policy.bat`? We're on Windows.**

No, that value breaks the rules several ways. The policy helper is the executable that computes Claude Code's managed settings, and `policyHelper.path` must be a string holding an absolute path in normalized form, meaning it contains no `.` or `..` segments. On Windows there is an extra requirement: the value must be a drive-letter path or a UNC path, and it must end in `.exe`. Your example is relative, contains `..`, and ends in `.bat`.

A path that violates these rules makes the helper run fail. When that happens on the startup run, Claude Code prints the reason and refuses to start, so check the path before you deploy it.